**Where MCP elicitation goes unanswered: Cowork, `claude -p`, unattended runs**

Elicitation lets a remote Model Context Protocol (MCP) server on specification version 2026-07-28 ask the person using Claude for input through a form or a link. A server shouldn't expect these requests to appear in Cowork where it's separate from chat. In Claude Code's non-interactive mode (`claude -p`), and in scheduled or unattended runs, nobody is there to answer them.